**`allowedMarketplaces` and `additionalMarketplaces` in Claude Code**

`allowedMarketplaces` is an alias for the Claude Code managed setting `strictKnownMarketplaces`, the allowlist of sources that plugin marketplaces may come from. `additionalMarketplaces` is an alias for `extraKnownMarketplaces`, the key that registers a marketplace on each machine. Both aliases need Claude Code v2.1.232 or later, and earlier clients ignore them. If one file contains both spellings of a key, Claude Code uses the value under the canonical name. A file read by machines on mixed versions should keep the canonical names.